**Trusting anything from Anthropic's identity host is too broad**

To save time, Owen's authorization server accepts any token whose issuer starts with `https://identity.anthropic.com`. His connector serves dozens of construction firms, each with its own workspace (tenant).

This shortcut breaks the Issuer check in Enterprise Managed Auth, the Claude Team and Enterprise feature that signs users in to a connector with a signed JWT called an identity assertion. Claude issuer URLs look like this:

```
https://identity.anthropic.com/issuers/<issuer-id>
```

They differ only in the path, so a prefix or host match lets other customers' users in. The `iss` claim must be an exact string match for a trusted issuer of the specific workspace, covering the whole URL including its path. Owen replaces the prefix test with a full comparison and runs it first, before fetching any keys. A mismatch is rejected with `invalid_grant`.